**The `caller` field (`BetaToolUseCaller`)**

`caller` is an optional field on browser tool use blocks in the Claude platform's beta Messages API, such as `BetaBrowserCloseTabToolUseBlock`. Its type is `BetaToolUseCaller`:

```
caller: optional BetaToolUseCaller
```

The field indicates which party invoked the tool call. There are two possibilities: the model made the call directly, or a server tool made it on the model's behalf.